**Q: We've piled up loads of memory stores. Must I pull them all and filter by date on my side?**

No, the `list` operation filters for you. Memory stores in Claude Managed Agents (public beta; collections of text documents that persist across sessions) can be listed with three filters:

- `created_at_gte` sets the earliest creation time.
- `created_at_lte` sets the latest creation time.
- `include_archived` controls whether archived stores are included.

Combine the two time filters to get the stores created within a window, such as a single month. Once you have the ones you want, stores also support `retrieve`, `update`, `delete` and `archive`. Check your selection before archiving, because there is no unarchive.